The Tool Runner in the Claude API SDK handles responses that contain multiple tool calls and formats the tool results automatically, so the developer doesn't write that handling. It is the recommended choice for most applications that use parallel tool use. The manual pattern, in which the application runs the calls and builds the results itself, is for cases that need direct control, such as custom batching, ordering, or error handling.